A time estimate produced by Claude Opus 5.6 usually rests on an assumption: that the model is the one doing the work. When people will carry out the task, the prompt should say so. For example, a request to estimate a refactoring job can include a sentence stating that two engineers will do the refactoring by hand. This check belongs to the prompt review recommended when migrating to Claude Opus 5.6.